**The `is-this-a-problem` skill: purpose and design**

Anthropic's GitHub repository anthropics/claude-for-legal includes a Product Counsel plugin, named product-legal, and one of its skills is `is-this-a-problem`. The skill gives a fast triage answer to a quick legal question, such as a product manager's Slack message. It is meant for moments when the user says "is this a problem", "quick question", "can we do X", "do I need legal review for" or "sanity check".

Its design rests on a view about such messages: most "quick legal question" Slacks fall into one of three groups. Some are not a problem, and the reply should say so fast. Others are real issues that need a real look and should be routed. A third group looks fine but has a trap, which has to be caught. Speed is the goal, because the product manager wants an answer and not a memo.

To sort questions that quickly, the skill compares them with a risk calibration, a table of what the user's own company blocks and what it waves through. The table sits under `## Risk calibration` in `~/.claude/plugins/config/claude-for-legal/product-legal/CLAUDE.md`, and the skill describes pattern-matching against it as its whole point.

The user passes the question as the argument:

```
/product-legal:is-this-a-problem "Can we use customer logos on the pricing page?"
```

Claude is instructed to answer in one minute with one of three calls, ✅ Fine, ⚠️ Needs a look or 🛑 Hold, followed by one sentence explaining why. A ⚠️ or 🛑 call must also name the next step.